Without a practice-area guide, the skills in Anthropic's legal-clinic plugin follow the pedagogy default chosen at setup (Guide, Assist or Teach) and flag all client-facing work for the supervisor to review. A supervisor who wants clinic-specific intake questions, review gates or pedagogy overrides for particular documents can write such a guide in 5-10 minutes. The cold-start interview raises the option, though Claude is told to complete the clinic profile before handing off. The command that builds the guide is `/legal-clinic:build-guide`.